**How to lay out a page for HD video in Zoom web SDKs**

Zoom web SDK video scales down automatically when its container is smaller than the required dimensions. The HD video resolution guide in the partner-built Zoom plugin for Claude lists five best practices: size the container correctly, handle window resize, check SharedArrayBuffer support, limit concurrent HD streams, and maintain a 16:9 aspect ratio. The three that concern layout are covered here.

**Step 1: Set a minimum size.** The guide's helper uses 1920×1080 px for a 1080 target and 1280×720 px for any other target, and it defaults to 720.

```javascript
function ensureHDContainer(container, targetResolution = 720) {
  const minWidth = targetResolution === 1080 ? 1920 : 1280;
  const minHeight = targetResolution === 1080 ? 1080 : 720;
  
  container.style.minWidth = `${minWidth}px`;
  container.style.minHeight = `${minHeight}px`;
  container.style.aspectRatio = '16/9';
}
```

**Step 2: Match quality to the space available.** A `resize` listener measures the container and requests the highest quality that fits, falling back to 360p below 1280×720.

```javascript
window.addEventListener('resize', () => {
  const container = document.getElementById('zoom-container');
  const rect = container.getBoundingClientRect();
  
  // Adjust quality based on available space
  if (rect.width >= 1920 && rect.height >= 1080) {
    stream.attachVideo(userId, VideoQuality.Video_1080P);
  } else if (rect.width >= 1280 && rect.height >= 720) {
    stream.attachVideo(userId, VideoQuality.Video_720P);
  } else {
    stream.attachVideo(userId, VideoQuality.Video_360P);
  }
});
```

**Step 3: Hold 16:9 in CSS.** A `padding-bottom` of 56.25% on a full-width, relatively positioned container gives the 16:9 shape, and the absolutely positioned `canvas` or `video` fills it.

```css
.video-container {
  position: relative;
  width: 100%;
  padding-bottom: 56.25%; /* 16:9 aspect ratio */
}

.video-container canvas,
.video-container video {
  position: absolute;
  top: 0;
  left: 0;
  width: 100%;
  height: 100%;
}
```